A technical writer has been asked to turn his health plan's standard letter into something the software can fill in for each case. He writes in Markdown and wonders whether he must convert it. The tool is the Prior Authorization Review skill, a Claude Code skill in anthropics/healthcare.

He can keep Markdown. Custom notification letter templates can be plain text (`.txt`), Markdown (`.md`) or any other text-based format. Creating one takes four steps. He makes a new file, then customizes the letterhead, formatting and content. Next he inserts the supported placeholders, which are bracketed names that the skill replaces automatically:

```
[DATE]
Member: [MEMBER_NAME]
Service: [SERVICE_DESCRIPTION]
```

Finally he saves the file under a descriptive name such as `medicare_approval_letter.txt`, where the word "approval" tells the skill which decision type the template serves.